AI Fluency for Scientists (beta), a Claude Academy course, is aimed at working scientists in the life sciences. Bench, computational and clinical scientists are all part of its audience, and none of them needs prior AI experience. Individual lessons last between 2 and 7 minutes. Most of them are hands-on exercises that the learner carries out in Claude.